**Prompt templates for recurring financial analyses with Claude**

A prompt template is a saved prompt that has already worked well and can be used again. For financial analyses that you run with Claude on a recurring basis, two related habits apply: save the prompt templates that proved successful, and establish a consistent prompt structure that you can reuse. Useful parts of such a structure include company tickers, exact metric names, time periods and the output format.